**Thinking adjustments for visibility**

Thinking on Claude Platform is the reasoning that precedes an answer, and the response leaves out its text by default. Two visibility needs justify changing that. One is wanting to see how Claude reached an answer. The other arises with long agent tasks, when users can't tell what's happening. In the Messages API, setting `display` to `"summarized"` fills each thinking block with a readable summary, and thinking titles show a short status line while Claude thinks.